An engineer at a web hosting company wanted Claude to inspect log files from the command line. He wrote his own tool definition, gave it the name `"bash"`, added a description and an `input_schema`, and assumed that the name would switch on Claude's built-in shell support.

The name alone does not do that. In the Claude API, a custom tool that happens to be called `"bash"` is an ordinary user-defined tool, and it has none of the built-in behavior of the Anthropic-defined bash tool. To get the real one, he deletes his definition and declares the tool by its versioned type and its name:

```json
{"type": "bash_20250124", "name": "bash"}
```

No `input_schema` goes with this declaration, because the schema for the bash tool's input is already built into the model.